**Q: Someone reported that the cache survives in one of Anthropic's own products when settings change. So my Claude API app should behave the same?**

Don't count on it. Reports from first-party product surfaces about keeping the prompt cache don't transfer to API customers, because the serving path differs. A report can be accurate for that product and still tell you nothing reliable about your requests.

Test any such claim with an API-side probe: make the change through the Claude API yourself and inspect the usage fields, including `cache_read_input_tokens`. Effort shows why this matters. On the Messages API, changing top-level effort mid-conversation can invalidate all or part of the cache, whatever has been reported about a first-party product.